**Q: Reading from Claude's prompt cache always costs 10% of the normal input price, whatever the model, correct?**

Not for every model. The price of a cache read differs by model, so no single figure holds for all of them. The 10% number comes from Anthropic's announcement of the prompt caching public beta for Claude 3.5 Sonnet, Claude 3 Opus and Claude 3 Haiku. There Anthropic said that a cache write (storing content in the cache) cost 25% more than the model's base input token price, and a cache read (using cached content) cost 10% of the base input token price.

In general, cached prompts are priced on two things: the number of input tokens you cache and how often you use that content.